**We're moving a service over to Claude and already have `tiktoken` wired in for measuring prompts. Can we just keep it?**

Replace it for your Claude traffic. `tiktoken` is OpenAI's tokenizer, and it should not be used to count Claude tokens. The accurate alternative is the Claude API's `count_tokens` endpoint, `POST /v1/messages/count_tokens`, which counts against the Claude model that you name in the request.

In the Anthropic Python SDK, the replacement looks like this:

```python
from anthropic import Anthropic

client = Anthropic()
prompt = "Review this pull request description."
resp = client.messages.count_tokens(
    model="claude-opus-5-6",
    messages=[{"role": "user", "content": prompt}],
)
print(resp.input_tokens)
```

Set `model` to the ID that your service uses for inference, since the counts are specific to each model.